**Finding out when the desktop settings changed**

Four administrators at a biotech startup share control of Claude Desktop. Whenever the app starts behaving differently, they scroll through a chat channel where each is supposed to post changes by hand, and half the entries are missing.

The Compliance API's Activity Feed replaces that channel. It keeps an audit record of activity such as Claude sign-ins, a member's role change, and saves of the Claude Desktop configuration and permission policies.

Recording begins when the Primary Owner turns on the **Compliance API** switch under **Organization settings > API**, so last week's mystery save won't be in the feed if the switch was off then. The switch starts recording in every organization under the same parent organization, so the Primary Owner should first check what the Compliance API captures in the others. Reading the feed takes a key with the `read:compliance_activities` scope.